Which Claude model received a deprecation notice on October 28, 2025? It was not Claude Haiku 3.5, whose deprecation Anthropic announced on December 19, 2025. Nor was it the Claude Sonnet 3.5 models, which had been deprecated on August 13, 2025 and were retired on October 28. The model named in that day's deprecation announcement was Claude Sonnet 3.7.